`server.registerResourceList()` appears in the mcp-builder skill's Node/TypeScript guide (anthropics/skills) as the way to list an MCP server's available resources dynamically. It takes an async callback that returns an object with a `resources` array, and each entry carries a `uri`, `name`, `mimeType` and `description`. The guide documents v1 of `@modelcontextprotocol/sdk` and is intended only for projects that already depend on that version.

```typescript
server.registerResourceList(async () => {
  const documents = await getAvailableDocuments();
  return {
    resources: documents.map(doc => ({
      uri: `file://documents/${doc.name}`,
      name: doc.name,
      mimeType: "text/plain",
      description: doc.description
    }))
  };
});
```